In an agent loop on the Claude API, the assistant reasons, asks for a tool, and waits while the application runs it. Stripping the reasoning from that waiting turn is the case to avoid, even in a harness that otherwise drops thinking blocks from the end of the history or drops them all. Under preserved thinking, the turn should retain its thinking for as long as its `tool_use` block still awaits the matching `tool_result`.